**Creating, revising or reordering a roadmap in Claude Cowork**

When priorities shift and a product roadmap needs reordering, when an existing roadmap needs an update, or when a team has to create a roadmap in the first place, Claude Cowork has a single skill for the work. Adding the Product Management plugin provides it, under the name `/roadmap-update`.